# Design note: MCP tool definitions that Claude Code can send

This note is for maintainers of MCP (Model Context Protocol) servers whose tools are used in Claude Code.

**Write schemas in draft 2020-12.** The API validates each tool's `input_schema`, the JSON Schema for its parameters, as JSON Schema draft 2020-12. One failing tool causes the entire request to be rejected:

```text
API Error: 400 ... tools.N.custom.input_schema: JSON schema is invalid
```

Users can't identify the tool from this message, because `N` is only its position in the request's tool list.

**Treat Claude Code's filter as incomplete.** While loading a server's tools, Claude Code excludes those whose schema would fail validation, so requests normally carry no such tool. The error still appears in some cases, such as when `$schema` declares a dialect other than draft 2020-12, or when feature flag fetching is on and the flags haven't arrived yet. Versions before v2.1.328 could hit it with fetching off as well.

**Keep names short.** The API's 128-character limit covers the full name, such as `mcp__<server>__<tool>`, so the server name counts toward it. For a server bundled in a plugin, the plugin name counts too, and users have to ask the plugin's maintainer to shorten the server or tool name. A user who has the server in their MCP configuration can rename it, for example from `analytics-database` to `db`, and then update permission rules and hook matchers. As maintainer, you can shorten the tool's name directly.

**Check the debug log.** A session started with `claude --debug` records an overlong name in `~/.claude/debug/<session-id>.txt`:

```text
Tool "mcp__<server>__<tool>" is not sent to Claude: its name has <N> characters and the API accepts at most 128
```